Diego, a web developer at an agency, is asked twice in a row whether to enable a small extension Claude wrote during his Claude Code session. His teammate saw only one question.

Their company turned on `forceHotReloadPrompt`, an option of the built-in `sec-default` plugin that asks before mods in a session's dev-mods folder load. The plugin reads no mode. In default, acceptEdits and plan modes, two questions are expected: the engine's about the folder, then the plugin's, which names the organization. In bypass, and in auto while its classifier runs, the plugin's is the only question.

Choosing `Turn them on` loads the folder's mods in that session. `Not now` refuses them, with `you answered Not now (forceHotReloadPrompt); <plugin> was not loaded`. Either answer stands for the process, so Diego is not asked again by the reload on each edit.